**Why a Managed Agents client shouldn't always wait for idle**

A client that holds its tool answers until the session goes idle may wait a long time, or forever, if the agent can keep working while calls are pending. Even when `session.status_idle` does arrive, its `event_ids` may omit waiting calls, and one call may show up on more than one idle event. The approach that works is to respond as each tool call event comes in and never execute a call twice. In Claude Managed Agents (beta), these conditions apply to sessions with async tools.